Lucía is founding a language-exchange site and wants video calls that look like her own product. She has one weekend to find out how much work that is, so she wants the smallest possible starting point, then something fuller.

Zoom's Video SDK has three repositories that fit those steps. `videosdk-web-helloworld` is a minimal hello world, which suits a first afternoon. `videosdk-web-sample` is the Web Video SDK sample for a closer look. `videosdk-web` is the NPM package for custom video, the piece her own project would install.

Each lives under `github.com/zoom`, for example https://github.com/zoom/videosdk-web. The Zoom plugin for Claude in Anthropic's `knowledge-work-plugins` repository lists all three under Video SDK in `skills/general/references/community-repos.md`, its curated list of official Zoom samples.